**`claude_directory_domain_checked`**

In the Compliance API feed (`GET /v1/compliance/activities`), `claude_directory_domain_checked` records a check of whether an organization controls a domain name it added, which is separate from its email domains. The activity has `domain` (the name checked), `result` (what the check found) and `method` (how it was checked). `method` is `dns_txt`, meaning a lookup for a DNS TXT record for the domain name, or `unspecified`.

```json
{
  "type": "claude_directory_domain_checked",
  "domain": "example.com",
  "method": "dns_txt",
  "result": "proven"
}
```